# Choosing a client registration mechanism for MCP authorization

An MCP client needs a client identifier that the authorization server recognizes. Version 2026-07-28 of the Model Context Protocol (MCP) authorization specification offers three ways to arrange this, and the right one depends on the relationship between client and server.

| Situation | Mechanism |
|---|---|
| Client and server have no prior relationship (the most common case) | Client ID Metadata Documents |
| Client and server already have a relationship | Pre-registration |
| Backwards compatibility or specific requirements | Dynamic Client Registration |

**Warning:** Dynamic Client Registration is deprecated as of protocol version 2026-07-28. New implementations should use Client ID Metadata Documents instead.

## If the client supports every option

A client that implements all of the mechanisms SHOULD work through these questions in order and stop at the first yes:

1. Does the client hold pre-registered client information for this server? Use it.
2. Does the authorization server support Client ID Metadata Documents? Use one.
3. Does the authorization server support Dynamic Client Registration? Use it as a fallback.
4. When nothing else is available, prompt the user to enter the client information.

## Where the answers come from

The client answers the first question from what it already has. Questions two and three are answered by the OAuth Authorization Server Metadata, in which an authorization server describes itself. The property `client_id_metadata_document_supported` signals support for Client ID Metadata Documents, as in this fragment:

```json
{
  "client_id_metadata_document_supported": true
}
```

A `registration_endpoint` in the same metadata signals support for Dynamic Client Registration. If both appear and the client has no pre-registered information, the priority order selects Client ID Metadata Documents.